**My repo already has an `AGENTS.md` with project instructions. Do I have to copy it all into a `CLAUDE.md` before the Code tab in Claude Desktop picks it up? I thought that was the only file it read.**

That is no longer necessary. Claude Desktop v2.2553.13 (2026-09-21) added `AGENTS.md` support in the Code tab: in a folder with no `CLAUDE.md`, Claude reads `AGENTS.md` for project instructions. Two conditions apply. The support covers folders that have no `CLAUDE.md`, so `AGENTS.md` serves as the file read in its absence. Also, at that release the feature was not yet available in third-party deployments of Claude Desktop.